Well-placed breakpoints can still produce no reads if the bytes in front of them differ between Claude API requests. A review of prompt caching should therefore begin with three questions. Does the system prompt stay identical? Do the tool list and model remain the same throughout the conversation? Do side calls such as sub-agents copy the parent's `system`, `tools` and `model` verbatim? These architectural decisions carry more weight than marker position, and adjusting `cache_control` placement comes after they are settled.